Ultrareview, the multi-agent cloud code review that Claude Code starts with `/code-review ultra`, is a premium feature. It bills against usage credits and does not draw on the usage included in a plan. Accounts on Pro, Max, and Ultra plans receive 3 free runs. That allotment is granted one time per account and never refreshes. Team and Enterprise plans include no free runs, and their reviews are billed to the organization. Ultrareview is a research preview, so its pricing may change.